`skill_name_taken` is an HTTP 409 `error_code` returned by Create Plugin Version (`POST /v1/organizations/plugins/{plugin_id}/versions`) in the Claude Plugins API. It applies when the Plugin is in the organization's library marketplace and the uploaded version adds a skill whose name matches an organization skill that this API does not list. The version is refused, and `details.skill_name` holds the conflicting name. The API serves Claude Enterprise organizations only, excluding Claude Console and HIPAA-readiness organizations.